A recruiter-turned-sales-lead has 23 promising names from a prospecting run but no way to reach them yet. He asks how contact details get filled in and whether all 23 are handled at once.

The Apollo plugin's `/apollo:prospect` skill enriches leads in step 5 with `mcp__claude_ai_Apollo_MCP__apollo_people_bulk_match`. For each person it passes `first_name`, `last_name` and `domain`, and it sets `reveal_personal_emails` to `true`.

Each call enriches up to 10 leads. When there are more than 10, the skill batches them into multiple calls, so enriching all 23 of his names would take at least three calls. Before this step runs, the skill tells Claude to state exactly how many credits will be consumed, so he sees the cost first.